Anthropic's test on a sample support agent, reported in its October 2026 article on folding subagents, found that folding one subagent into another lowered latency but broke a process that had been passing. The main agent held the order lookup tool and answered on its own, without asking the shipping specialist for the delivery date. The break appeared in only one run out of two. Anthropic therefore advises running each eval task more than once and, before each change, having a task for every chain of agents that runs together in production and for every rule the agent must not break.